**Q: Do I have to send real traffic to Claude Fable 5.2 to learn whether my history handling trips the prefix check?**

No. The prefix check rejects a request with a 400 error when `system`, `tools` or earlier messages changed mid-conversation and thinking blocks are sent back. You can find those edits before switching production by running the prefix check failure test against the model you use now, Claude Fable 5.1 or Claude Opus 5.5. If you use the MCP connector with an unpinned tool list, also run it against `claude-fable-5-2`.

Consider conversations already in progress as well. One that began on Claude Fable 5.1 or Claude Opus 5.5 can continue on Claude Fable 5.2, but it can get the 400 error if you changed `system`, `tools` or earlier messages in it.